Prompts are not stored, Claude's outputs are not stored, and yet one item does linger: the JSON schema, held in a cache for as long as 24 hours from its last use. Add the restrictions that apply to Covered Models, and the result is eligibility for zero data retention with qualifications. Claude Platform gives that status to strict tool use, the `strict: true` setting that enforces a schema on tool inputs.